**Finding unused skills that take up context in Claude Code**

Loaded skills have a cost in context even when they go unused. A Claude Code user who wants to trim them needs two pieces of information: which skills sit idle, and how much context they cost. Version 2.1.261 of September 4, 2026 introduced a slash command that displays both, called `/skill-doctor`.

```text
/skill-doctor
```